Cost savings and latency savings did not move together in two figures Anthropic published for Claude. A 10,000-token many-shot prompt cost 86% less, yet its time to first token improved only 31%, from 1.6s to 1.1s. A 10-turn conversation with a long system prompt cost 53% less while its time to first token improved 75%, from roughly 10s to roughly 2.5s. Both results appeared in the announcement of prompt caching, which caches reusable context between API calls.